**The srt Java proxy agent**

The Java proxy agent of Anthropic Sandbox Runtime (srt) is a small `-javaagent` that srt injects through `JAVA_TOOL_OPTIONS` on macOS and Linux. That variable carries only the path of the jar, and the proxy credential stays in `HTTPS_PROXY`. When a JVM starts, the agent does three things. It sets `http[s].proxyHost`/`Port` and `http.nonProxyHosts` from the proxy environment variables, it re-enables Basic auth for CONNECT tunnels, and it installs an Authenticator for the proxy endpoint.